A developer building a garden-planning service finds a handy plant-database MCP (Model Context Protocol) server from an unknown author. The plan is to run it on the company network and hand all of its tools to a Claude agent that also has a shell.

Claude Managed Agents (beta) can wrap an MCP server as custom tools through a self-hosted sandbox worker, but only servers the developer operates or trusts should be wrapped. Each wrapped tool's name, description, and results enter the model's context. They are untrusted input, able to influence what the agent does with its other tools, `bash` on the worker host included. An unvetted server does not meet that bar.

Even with a trusted server, declare only the tools the agent is meant to use. Custom tools also default to `always_allow`, whereas the MCP toolset defaults to `always_ask`, so add a `permission_policy` to each wrapped tool.